Model coverage for citations on Claude Platform is complete: every Claude model supports the feature through the Messages API. With citations enabled on a `document` block, the response contains text blocks whose `citations` lists hold the supporting passages in `cited_text`. Supported models include `claude-opus-5-6`, `claude-sonnet-5-6` and `claude-haiku-5-5`. A developer has no special model to look for when adding cited responses to an application.